To see only connectors or only skills in Claude's combined list of plugins, skills, and connectors, use the quick filters on the Plugins page; the type shown on each card confirms what an item is. To explore by department, industry, topic, or everyday life, use the page's categories. Whichever you open, plugin or connector, the details appear in one shared layout. The page is live for Free, Pro, Max, and Ultra, with Team rollout from November 30, 2026 and Enterprise in the weeks after.